The payload of `workflow_run.created` in Claude Managed Agents (beta) describes a workflow run, an execution of an agent-written program, as it starts. It is the run's first event:

```json
{
  "type": "workflow_run.created",
  "id": "sevt_01abc...",
  "workflow_run_id": "wrun_01J8XkN5uT3vHpLqRfWdY2",
  "name": "Find change-of-control clauses",
  "description": "Reads each contract and lists those that have the clause.",
  "phases": [
    {
      "id": "wrph_01Kd3a1f3",
      "name": "Read the contracts",
      "description": "Reads each contract for the clause."
    },
    { "id": "wrph_01Kd3b7c9", "name": "Reconcile the findings", "description": null }
  ],
  "processed_at": "2026-10-09T14:01:45Z"
}
```

The event `id` starts with `sevt_`, the run ID with `wrun_`, and each phase ID with `wrph_`. A phase's `description` can be `null`, as the second phase shows.